**Delegated scope for Smart Reports in the Compliance API activity feed**

A Smart Report is an aggregate analysis of an organization's usage over a date range. Organization admins can trigger these reports, and so can delegates, who are members allowed to run reports on a limited scope. That limited scope, called the delegated scope, is either a set of directory groups or a set of values of one directory attribute.

Whenever a member's delegated scope changes, the Claude Compliance API activity feed (`GET /v1/compliance/activities`) records an activity of type `claude_insights_resource_access_updated`. An organization admin may have set or revoked the scope, or Smart Reports itself, acting as a system actor, may have revoked it because the member left the organization. The required field `account_id`, with a value such as "user_01HX...", names the member whose scope changed. Whoever made the change appears separately in `actor`.

The activity describes additions and removals. For groups, two optional string arrays do the work: `added_scim_group_ids` holds the directory groups the change added to the member's scope, and `removed_scim_group_ids` holds those it took away.

Attribute changes need two fields per direction, one for the attribute and one for its values. `added_scope_attribute` names the directory attribute ("department" or "cost_center") and `added_scope_attribute_values` lists the values added, written as the customer's directory carries them. On the removal side, the matching pair is `removed_scope_attribute` and `removed_scope_attribute_values`. Each attribute-name field is unset when no value moved in its direction.

An abbreviated activity that grants a member one department looks like this:

```json
{
  "type": "claude_insights_resource_access_updated",
  "account_id": "user_01HX...",
  "added_scope_attribute": "department",
  "added_scope_attribute_values": ["Engineering"],
  "removed_scope_attribute": null
}
```